Claude Managed Agents, the feature whose sessions can be inspected in the Claude Console session viewer, is in beta. That status applies on both supported platforms, the Claude API and Claude Platform on AWS. The beta header associated with the feature has this value:

```
managed-agents-2026-04-01
```